So that a business owner can send outreach manually, each drafted message is presented as a copy block on an HTML page. The same house-style page counts prospects found, drafted and sent in stat tiles, lists prospects in rows with the reason for each, and adds a pill label to inferred contacts. This visual artifact is the default output of grow-pipeline, a skill in Anthropic's small-business plugin.